`True` and `False` (`true` and `false` in TypeScript) are the two answers a `confirm` callable gives in the beta browser toolset of Anthropic's Python and TypeScript SDKs. `confirm` is the approval function the SDK calls before a browser action from Claude runs. `True` runs the pending call, and `False` refuses it. A yes is tied to the page as the latest state report showed it, and the page can change between that report and the moment the call executes.